Channel setup in the Claude Tag API accepts the `enabled` setting, written `Enabled` in C# and Go. Setting up a Slack channel with `enabled` set to `true` turns Claude on there, which is the first step for each approved channel. If the channel is already set up, its other settings are kept. The next step is attaching the Bundles (named sets of access) that the channel needs. The Claude Tag API is in beta and is limited to Claude Enterprise organizations.